"Movie night" should make a smart-home assistant dim the lights, close the blinds and post a message on the hallway display. Once, only the lights changed. Another time the display showed half a sentence. The code executes whatever function calls it finds in a reply.

These are strict tools (`strict: true`) on the Claude API, and both replies stopped early. At an early stop, a strict call that doesn't match its schema is omitted, along with every call after it. On a stream, that call's block can remain open. At a stop sequence, a refusal or the context window limit, the response can retain a cut-off call provided it matches the schema, and a value inside it can be incomplete.

A call's presence therefore doesn't prove that it is whole. The assistant should run tools only when `stop_reason` is `tool_use`.